**Carrying approvals across a push in Claude Approvals**

A pull request often gets new commits after someone has approved it. Deciding whether that approval, or a classifier's earlier answer, should survive the changed diff depends on how big the change was. Claude Approvals measures this with the `claude/diff` classifier, which compares the pull request against its state at the approval or earlier answer. The place to act on that rating is a condition under a rule's `reuse` key in `.claude/approvals.yml`. Expect one failure case: with no answer from `claude/diff`, a condition that depends on it carries nothing forward.